**Unrecognized keys in Claude Desktop managed configuration**

An unrecognized key is a managed configuration key that a device's installed version of Claude Desktop doesn't know. The rule for administrators is to update the device before adding such a key. How an earlier version handles it differs by platform. On Windows and Linux, it can turn off settings from the in-app configuration window, the Enterprise Admin Console, or a bootstrap server under certain conditions. On macOS, the app doesn't see the key and keeps its settings.